Custom tools in Claude Managed Agents are defined by three parts: a name, a description and an input schema. The definition contains no implementation, because the handler code that answers each call belongs to the developer's own app. A custom tool is appropriate only when that app must be the one responding. For a third-party service like GitHub, Linear or Slack, an MCP server is the suggested route.